Ingrid administers developer tools at a company that moved its remote Claude Code work onto machines it provisions. A colleague assumes Anthropic's network filtering and token handling came along with the move.

That assumption is wrong for Claude Code cloud sessions routed to a self-hosted environment. By default, a cloud session runs shell commands and file edits in an isolated, Anthropic-managed VM, where a network proxy enforces a default allowlist and a separate proxy keeps the GitHub token outside the sandbox. Sessions that an organization routes to a self-hosted environment run on infrastructure the organization provisions instead. There, three things become the deployment's responsibility: isolation, egress control (what the session may reach on the network), and git credentials. Ingrid's team has to plan and review each of the three for its own environment.